When the BigQuery REST API answers `404 notFound` for a job that does exist, the cause can be a missing or incorrect `?location=` parameter, so the error is misleading. Jobs execute wherever their data is located, and each later call that polls status (`jobs.get`), fetches results (`getQueryResults`) or cancels (`jobs.cancel`) must repeat that location. The bigquery plugin's bigquery-api skill in anthropics/claude-tag-plugins describes this rule under the name location pinning.